**Q: Our admin controls plugins and the Engineering plugin isn't available to me in Claude Cowork. Am I blocked from doing the sprint retro and on-call handoff until that changes?**

No. The Engineering plugin is optional for this Claude Cowork workflow. If your admin manages plugins and it isn't available yet, skip that setup step and use a plain prompt, which works without it. The plugin contributes two pre-structured skills, `/tech-debt` for the retro and `/standup` for the handoff, but you can state the same job yourself. Ask Claude to read the just-closed cycle and two weeks of your team and on-call channels, then write a retro (shipped, slipped with reasons, themes) and a separate handoff (open alerts, toil, what to watch).